**Q: Do I have to decide myself which part of a Claude prompt gets cached? I'm new and would like the API to pick.**

You can let it pick. Prompt caching, which lowers the cost of context you send repeatedly, has an automatic mode that is the simplest option. In the Python SDK, pass `cache_control={"type": "ephemeral"}` as a top-level argument of `client.messages.create(...)`, alongside `model` and `messages`. The API then caches the last cacheable block of the request.

```python
response = client.messages.create(
    model="claude-opus-5-6",
    max_tokens=16000,
    cache_control={"type": "ephemeral"},
    system=large_document_text,
    messages=[{"role": "user", "content": "List the open action items"}]
)
```

In this call, `large_document_text` is the long context you reuse. Expect full cost on the first request and a reduced price for the cached portion on later ones.